**Everyone here already has a Microsoft Entra ID login. Can my MCP server simply name Entra ID as its authorization server for the Claude Office add-ins?**

No. The Claude for M365 add-ins require an authorization server that accepts dynamic client registration (RFC 7591) for a public client with no secret, and Entra ID doesn't offer dynamic client registration. Your MCP server therefore can't name Entra ID itself.

Users can still sign in through Entra ID if you run your own authorization server that redirects them there. That server has to meet the add-in's OAuth sign-in requirements, which include HTTPS, an open `registration_endpoint`, endpoints that share one origin, CORS headers, and acceptance of the redirect URI `https://pivot.claude.ai/auth/gateway-callback`. After sign-in, your authorization server sends the browser to that redirect URI and issues the tokens.